A market research dashboard runs several agents together and gives each one a column. Live text already works for the main conversation, and the developer assumes the helper agents need a different mechanism.

They use the same one. In a multiagent session of Claude Managed Agents (beta), each session thread has an event stream of its own, and that stream accepts the `event_deltas[]` query parameter exactly as the session-level stream does. The accepted values are `agent.message` and `agent.thinking`, and any other value returns a 400 error.

```text
GET /v1/sessions/{session_id}/threads/{thread_id}/stream?event_deltas%5B%5D=agent.message
```

The brackets are percent-encoded here as `%5B%5D`, because `[]` is a glob pattern in a shell. Opt-in applies per connection, so each column's stream carries the parameter itself. With `agent.message`, the column receives `event_start` and then `event_delta` text fragments, while `agent.thinking` produces only an `event_start`.